For the setup call with a radio network, the developer of a podcast show-notes generator has planned a live demo: send a request to Claude, have the network refresh its Amazon S3 bucket, and watch a new file land on screen.

That plan risks an awkward empty bucket. With Enterprise Frontier Safeguards (EFS) on Claude Platform, new objects can take a while to appear in a bucket that the customer holds. The same is true for Google Cloud Storage buckets. Telling the customer to expect this delay is part of setting them up.

A better sequence is to send test requests through the network's linked workspace, with the network's user profile ID, and explain beforehand that the objects may not show up right away. The network then checks its bucket for them, and real traffic waits until the attach is confirmed.